An agent on Claude Sonnet 5.5 that should act without thinking first can't use the usual off value, since `thinking` type `"disabled"` returns a 400 error there, as does `"enabled"`. Sending no `thinking` field doesn't help either, because this model defaults to adaptive thinking. The Messages API setting that removes up-front thinking is `{"type": "between_tools"}`. Two limits apply. Effort has to be `low`, `medium` or `high`, as `xhigh` and `max` cause a 400 error. The value also isn't portable, because Sonnet 5.5 is the only model that takes it.